During a code review, Anselm sees that a teammate's logging line reads `id` from the response after an add-on is removed from their Claude Enterprise organization. The same response carries a second field with an identical value, and he wants to know which one to standardize on.

The response comes from the Plugins API's Delete Plugin endpoint, `DELETE /v1/organizations/plugins/{plugin_id}`, which returns a `DeletedPlugin` object:

```json
{
  "id": "plugin_01JyHfbRkZvD1gW7oTqXc3Ne",
  "plugin_id": "plugin_01JyHfbRkZvD1gW7oTqXc3Ne",
  "type": "plugin_deleted"
}
```

Here `id` is deprecated, and `plugin_id` is the field to use instead. Both hold the deleted Plugin's ID, and `id` always has the same value as `plugin_id`. Anselm can ask his teammate to switch the logging line to `plugin_id`; since the two values always match, the logged output stays the same and the code stops depending on a deprecated field.